Step 5 of the competitive-analysis skill in Anthropic's anthropics/financial-services repository pairs five positioning visualizations with the situations they suit. A 2×2 matrix is for two dominant competitive factors, and a radar or spider chart is for multi-factor comparison. A tier diagram fits when competitors cluster naturally into strategic groups. Vertical industries get a value chain map, and platform markets get an ecosystem map. For 2×2 axis pairs by industry, the skill points to its `references/frameworks.md` file.